**Q: Why does Claude Managed Agents show as "not eligible" for ZDR? Is that only a setting I haven't found?**

No setting changes it, because it follows from how the product works. Sessions in Claude Managed Agents (beta) are stateful resources: each session is a running agent instance, and its transcript persists until you delete it. That server-side storage is the reason Managed Agents is not eligible for Zero Data Retention (ZDR).

One exception exists: self-hosted Managed Agents under Legacy ZDR. In self-hosted Claude Managed Agents, the whole service runs on your own infrastructure and you store that data yourself. In every setup you keep control of the data. You can delete sessions through the API at any time, and you can separately delete any files that you uploaded.